**We want the tool to show up to Claude as `calculate_sum` from both our PHP and Java backends. How do we control that?**

Each SDK's beta tool runner gets the name from a different place. In PHP you state it yourself, as the `name` key of the `definition` array passed to `BetaRunnableTool`:

```php
'name' => 'calculate_sum',
```

Java derives the name. The Anthropic Java SDK takes the tool's input class, the class whose fields describe the parameters, and snake-cases its name. An input class called `CalculateSum` therefore becomes the tool `calculate_sum`. To keep both backends aligned, type the snake-case string in PHP and pick the Java class name that converts to it. A change of class name in Java changes the derived tool name, while PHP's name stays whatever string you wrote.